What a property holds now agrees with its declared type in v1 of the Claude API PHP SDK, the release for API version `2026-10-21`. Before v1, an enum case that you passed in stayed a case. Now it is stored as the case's value. The JSON on the wire is identical, and response objects behave as before, but comparing a read-back property with a case silently gives false. The calls concerned are `with()` and setters such as `withAllowedCallers()`, which take either form as input.

```php
$tool = CodeExecutionTool20250825::with(allowedCallers: [AllowedCaller::DIRECT]);
in_array(AllowedCaller::DIRECT->value, $tool->allowedCallers, true);
```